The Pine Labs One connector for Claude lets merchants view their profile, stores, POS terminals, recent transactions, transaction summaries, settlements, payouts and service-ticket status. Its listing sets a limit on money movement: the connector does not initiate payments, refunds, payouts or transfers of funds. A merchant can therefore look at payouts through Claude but cannot start one with this connector.